# Questions from connector authors: tracking a Claude Connectors Directory submission

These answers are for authors who have submitted a remote MCP server (an internet-hosted server that provides tools and data to Claude) or an MCP App to the Connectors Directory.

**Where can I see what state my submission is in?**
Open the developer portal at claude.ai/directory/manage, the same place where you submitted. The status of the submission is shown there.

**A reviewer may have commented on my connector. Where would I read that?**
Reviewer feedback appears in the portal too. Not every submission is seen by a person: all get Anthropic's automatic policy compliance scan, and only some get a human review on top of it. One exchange does happen outside the portal. If a listing goes to Verified review, the reviewer asks for test access by email, and credentials should never be put in the portal.

**How many days does a review by a person take?**
There is no set number. Review times vary with the volume of the queue.

**When will I learn how my server is doing and how much it is used?**
Server health and usage metrics become available to you after publication. Approval alone doesn't publish a connector. It has to be listed with **Publish** on its portal page, and a listing that uses **Multiple URLs** or **URL pattern** under **Users connect to different URLs** needs the **Verified** label before that can happen.

**Whom do I contact to escalate?**
Send an email to `mcp-review@anthropic.com`, the address for escalations about a connector submission.